**Q: New to this, sorry if it's obvious. Before I build the sandbox image for Claude Managed Agents self-hosted sandboxes on Kubernetes, do I have to go pick an `ant` version myself?**

No. The Dockerfile for the image, `sandboxes/image/Dockerfile` in the anthropics/anthropic-cli repository, already pins a release of the `ant` CLI that satisfies the worker's minimum of 1.32.0. That minimum exists because 1.32.0 is the first release that runs without an environment key and takes the work item's secret payload from `ANTHROPIC_WORK_SECRET_FILE`. Leaving the pin alone meets the requirement. If you change `ANT_VERSION`, stay at 1.32.0 or above: an older value yields an image whose worker refuses to start.